# Briefing: How the Claude for Teachers Skills Relate to Academic Standards

**Subject.** The agent skills included with Claude for Teachers have their source code and evaluation framework in the GitHub repository anthropics/k12-teacher-skills, which is titled "Agent Skills for K-12 Teachers." Academic standards appear in three places in that work: in a collaboration, in a connector and in the output of a skill.

**The collaboration.** Anthropic and Learning Commons co-developed the materials in the repository that are noted as such. Their shared goal was to help Claude create classroom materials with two qualities: grounding in academic standards, and adherence to best practices from learning science research.

**The connector.** The Learning Commons Knowledge Graph is a Claude connector that is included for all teachers using Claude for Teachers. Through it, Claude has access to academic standards across all 50 states and to the progressions beneath them. The skills are written to make effective use of this connector.

**The output.** One skill whose output is tied to standards is `k12-lesson-plan-creation`. It builds lesson plans that are classroom-ready and standards-aligned. A plan can also be aligned to the teacher's own curriculum, though that alignment is optional.

**A condition to note.** The repository's README addresses environments that lack the connector's tools, and its advice is to "adapt the skills if your environment does not have access to these tools."